**Version resolution order for Claude Code plugins**

For a marketplace you added by source, Claude Code chooses a versioning rule from the `source` type of the plugin's marketplace entry. Every source type except `command` follows this order:

1. The `version` field in the plugin's manifest.
2. The `version` field in the plugin's marketplace entry.
3. A value derived from the source type, such as a commit SHA, a digest or `unknown`, used when neither field is set.

The resulting version is what Claude Code uses to detect updates.